`/status`, entered inside Claude Code after a gateway sign-in, confirms the connection to Claude for Government (where Claude Code is in early access). Three fields matter. **API provider** should read **Cloud gateway**. **Gateway URL** should show the agency's gateway address, the one deployed in `forceLoginGatewayUrl`. **Setting sources** should list **Enterprise managed settings (remote)**. This is one of the checks an ordinary user runs on a test device before the command-line tool is rolled out more widely.